**Q: What does the Retriever class actually do? Is it a third kind of search?**

No, it is a coordinator. In the multi-index RAG (retrieval-augmented generation) pipeline taught in Claude Academy's Building with the Claude API course, the Python `Retriever` class wraps search indexes, such as `VectorIndex` for semantic search with embeddings and `BM25Index` for lexical search with BM25. Its job has three steps:

1. Forward the user's query to every index it wraps.
2. Collect the results that each index returns.
3. Merge those results with reciprocal rank fusion, a technique that scores each text chunk from its rank in each list.

The searching itself happens in the wrapped indexes, and the `Retriever` gives your application one interface to all of them.